MCP tunnels, linked billing (beta), workload authorization grants (beta), and signing in with Claude (beta) are four features that Claude Models on Google Cloud (Anthropic managed) doesn't support. For signing in with Claude there is a stated alternative: create your app in an organization on the first-party Claude API. The MCP connector (beta) is a different feature from MCP tunnels and is available on this platform.